A ticket assigned to the developer of a Java crop-insurance letter drafter reads: "Target Claude Platform on AWS." He plans to delete the existing Claude dependency and swap in whichever library looks AWS-related.

Both halves of that plan need correcting. In the Anthropic Java SDK, a cloud platform artifact is added beside `anthropic-java`, so the core dependency stays:

```groovy
implementation("com.anthropic:anthropic-java:3.24.0")
```

The artifact that matches Claude Platform on AWS is `anthropic-java-aws`. It has to carry the same version as the core library, which here means `3.24.0` for both.

`anthropic-java-bedrock` also exists, but it is a separate cloud artifact and is not the one for Claude Platform on AWS. A project that needs it adds it by the same rule: next to `anthropic-java`, at an identical version.